Projects, teams, messages and skills are the subjects named by six tools in one Claude plugin for building websites and web apps. The project tools are `get_project`, `list_projects` and `run_project_command`, and the remaining three are `list_teams`, `get_messages` and `skill_info`. They belong to Macaly Cloud, whose Claude marketplace listing shows them alongside its app, deployment, file and media tools.